After a warehouse clerk's automation clicks "Generate report" on the inventory site, the page takes a while to fill in. The engineer who set it up on the Claude Messages API browser toolset asks how long a single pause can last, hoping for a full minute.

The `wait` action pauses for a given duration. Its input, `BrowserWaitInput`, has a `duration` number measured in seconds, with a minimum of 0 and a maximum of 30. A value of 60 falls outside that range, so one call can cover at most half a minute.

A pause of twelve seconds looks like this:

```json
{"duration": 12}
```

The block that carries this input is a `BrowserWaitToolUseBlock`, with `name: "wait"` and `toolset_name: "browser"`. An optional `tab_id` can also name the tab.